An event planner is about to invite a freelance photographer into a project's Slack channel as a guest. Claude is set up in that channel, and she asks the workspace administrator which setting governs Claude while a guest is present.

The setting is `guest_policy`. For a Claude Tag Slack channel, it controls what Claude does in the channel while a Slack guest is in it. The nearest settings level that sets it decides.

The administrator can read it with the `anthropic_beta_claude_tag_slack_channels` data source of the Anthropic Terraform provider, where `items.settings.guest_policy` is read-only and has three options: `allow`, `channel_only` and `restrict`.

```hcl
data "anthropic_beta_claude_tag_slack_channels" "project" {
  slack_workspace_id = "T0123ABCD"
  slack_channel_id   = "C0456EFGH"
  include_inherited  = true
}
```

Setting `include_inherited = true` returns the policy that applies in the channel, and `sources.guest_policy` names its level.